**We're upgrading our classic projects. Does that make my tagging script obsolete?**

*I wrote it back when all of our claude.ai projects were the chat-bundling kind, and I figured the new projects experience couldn't be tagged by API.*

It can. The Admin API project tag endpoints (beta, for eligible Claude Enterprise organizations) work with both kinds: classic projects, whose IDs start with `claude_proj_`, and projects in the new projects experience, whose IDs start with `chan_`. What changes is the ID. After an upgrade, new work runs in the upgraded project, which has its own ID, so pass that `chan_` ID as the first argument in this Python SDK call:

```python
client = anthropic.Anthropic()

project_tags = client.beta.organization.apps.projects.tags.update(
    "claude_proj_01KGp4eZNug9ri4kE35RSppq",
    tags={"cost_code": "CC-4410", "team": "research"},
)
```

Some projects are exceptions, such as those protected with trusted devices, which return `404`.